An operations engineer runs a nightly Claude Code job with a replacement system prompt. The prompt holds a long, fixed rulebook plus a few lines about that night's run, and she wants the fixed part cached separately from the part that changes.

Claude Code handles this with a marker line. Between the instructions that are the same on every run and the per-run context, she adds a line containing only `__SYSTEM_PROMPT_DYNAMIC_BOUNDARY__`:

```text
You triage nightly build logs. List each failure with its likely cause.
__SYSTEM_PROMPT_DYNAMIC_BOUNDARY__
Tonight's branch: release-candidate
```

The text above that line gets its own cache breakpoint. She loads the file with the replacement flag, in print mode (`-p`, non-interactive):

```bash
claude -p --system-prompt-file ./custom-prompt.txt "Triage the logs"
```

The marker requires Claude Code v2.1.275 or later, and some setups need v2.1.334 or later.